The CAD adapter in the Claude for Manufacturing plugin, described in `cad-adapter.md`, has three callers. They are the `design-space-explore` skill, step 7 of the `rfq-to-quote` skill (its design step), and the CAM path of the `quote-build` skill. The last of these handles setups, operations, toolpaths and machining time, working on the model that `rfq-to-quote` built and that the estimator confirmed.